# Code review: a project CLAUDE.md for Claude Code

A teammate proposes this CLAUDE.md, the file of persistent project instructions that Claude Code reads:

```markdown
# Project rules

- Format code nicely.
- Run the linter before every commit, without exception.
- Start each commit message with the ticket number.
```

**General remark.** The draft treats the file as enforced configuration, and it isn't. Claude Code sends CLAUDE.md content as a user message after the system prompt; it is not part of the system prompt. Claude reads the text and tries to follow it, with no guarantee of strict compliance, and vague or conflicting lines are the most at risk.

**"Format code nicely."** Replace this with something specific, such as "Use 2-space indentation," which works better. Before merging, also check the other CLAUDE.md files for a different indentation rule, because Claude may pick either one arbitrarily when two files give different guidance for the same behavior.

**"Run the linter before every commit."** This step has to happen at a specific point, so it should be a hook. Hooks are shell commands that execute at fixed lifecycle events, and they take effect whatever Claude decides to do. The same advice covers steps that must follow each file edit.

**"Start each commit message with the ticket number."** The rule is concrete, but it can compete with guidance that Claude Code adds on its own. When a CLAUDE.md defines commit or pull request rules, switch off the built-in ones with the `includeGitInstructions` setting, or change the attribution text with the `attribution` setting.